**After we limited connections on self-hosted Claude Managed Agents, Kubernetes began restarting our pods under load. What's going on?**

Most likely your health probes are stuck in line. `server.max_connections` (`CMA_SERVER__MAX_CONNECTIONS`) caps how many connections the server holds open at once on `server.addr`, its listening address. Everything counts against that cap: event streams, worker polls, and health probes alike.

Once the limit is reached, a new connection waits until another one closes or its client gives up. A probe waits the same way, and the kubelet restarts a pod whose probes wait too long. Raise the number so that streams, polls, and probes all fit, or go back to the default of `0`, which means no limit.